**Briefing: before shipping an update to a Zoom Meeting SDK macOS app**

**Reference used.** The Meeting SDK macOS 5-Minute Preflight Runbook is the `RUNBOOK.md` file in the `meeting-sdk/macos` skill of the Zoom plugin, a partner-built Claude plugin in the GitHub repository anthropics/knowledge-work-plugins. It is written for use ahead of deep debugging. Following it is a recommended convention; it is not a required skill file, and `SKILL.md` is the skill's entrypoint.

**Names.** The runbook warns that SDK and API names can drift by version. Before release, current names should be validated against the docs or the raw docs. The raw-doc paths it lists are:

```
raw-docs/developers.zoom.us/docs/meeting-sdk/macos/
raw-docs/marketplacefront.zoom.us/sdk/meeting-sdk/macos/
```

**Versions.** Quarterly version enforcement windows should be re-checked before release updates.

**Teardown.** The app should exit the meeting and release SDK resources cleanly, and it should remove its listeners and subscriptions when a component or the whole app is torn down.

**Quick probes.** The runbook gives three short tests of a working integration. In the first, init and auth succeed ahead of any join or start attempt. In the second, the join/start flow finishes once on the target platform and no stale state is involved. In the third, audio, video and share, the core media controls, respond to the events they are expected to respond to.